A team lead who has just been allowed to run reports on their group's Claude usage won't receive any notice, so the person granting access may want to tell them directly. The route to pass along is short: in Claude, click your name in the lower left corner, open Analytics, and select Smart reports. This applies to smart reports delegates on Claude Enterprise plans.